Who holds the conversation between turns? In a custom Messages API loop your code does, with lines such as this Python statement running before the whole array is passed back on the next call:

```python
messages.append({"role": "assistant", "content": response.content})
```

Here `messages` is the history array and `response` is the latest model reply. After migration the server holds the history and your code exchanges events instead. The resource that stores it is the session in Claude Managed Agents (beta).